Marcus manages a support team and is surprised when a Claude Code agent that normally works in the engineering Slack channel posts in his team's channel. He asks an administrator whether it was given permission to speak there or only to read.

The Claude Compliance API records such grants as `ccr_agent_slack_access_scope_created` activities. One appears when a Claude Code agent is granted access to read or write in an additional Slack channel beyond the one it is assigned to.

```
GET /v1/compliance/activities?activity_types[]=ccr_agent_slack_access_scope_created
```

The administrator finds the entry whose `slack_channel_id` and `slack_team_id` match Marcus's channel and workspace, and reads `agent_id` (like "cagt_01HX...") to confirm the agent. The boolean `can_write` settles the question: it says whether the grant includes permission to post messages in addition to reading. An empty `slack_channel_id` means a workspace-wide grant.